**Claude API: which endpoints create a service account and list the existing ones?**

Both operations use the same path in the Claude API, and the HTTP method decides which one runs:

```
POST /v1/organizations/service_accounts
GET  /v1/organizations/service_accounts
```

The `POST` request is Create Service Account, and the `GET` request is List Service Accounts. Neither path includes a service account ID.

For authentication, each call needs an OAuth access token with the `org:admin` scope, obtained from `ant auth login --scope org:admin` or from a workload identity federation rule. Admin API keys are not accepted for either call, and that applies to the read-only list request just as it does to the create request.